Impel, the automotive AI company, prioritizes AI agents by stack-ranking its biggest business problems and funding them like investments. According to Anthropic's case study, leadership collected close to 100 agent candidates and culled them to fewer than 40, or 30 to 40 opportunities. Each candidate was mapped to one of six root-cause clusters, ranging from revenue leak & retention risk to talent performance & ramp speed. Leadership then scored each cluster on impact and build complexity and placed it in a bucket labeled fund-now, back-half or next-year.